# Questions administrators ask before adopting Claude Platform on AWS for Claude Desktop on 3P

Claude Desktop on 3P is Claude Desktop connected to a third-party inference provider, and Claude Platform on AWS is one of the choices.

*Does AWS process our conversations exclusively?* No. Conversations go to Anthropic under Anthropic's Commercial Terms of Service. Amazon Bedrock is the deployment to use when AWS must be the sole data processor.

*We purchase the Claude API straight from Anthropic. Is this our provider?* No, that case uses the Claude API deployment of Claude Desktop on 3P.

*If HIPAA readiness is enabled, can sessions include protected health information (PHI)?* No. Anthropic's business associate agreement (BAA) leaves out Claude Desktop on Claude Platform on AWS even with HIPAA readiness enabled, and the same holds for Claude Models on Google Cloud (Anthropic managed). Keep PHI out of sessions on either provider.

*Where do we configure it?* There are four routes: in the app, with MDM, with a bootstrap server, or in the Enterprise Admin Console. A configuration built in the app reaches other devices when you click **Export** in the in-app configuration window and deploy the file with MDM.

*How does the app prove who is calling?* You pick one method:

| Method | You supply | Suited to |
| - | - | - |
| AWS sign-in | IAM Identity Center details | Individual sign-in, with no AWS tools on devices |
| AWS profile | A named profile per device | Developers already using the AWS CLI |
| API key | A key in the configuration | Trials; one shared long-lived key, so requests aren't tied to people |
| Helper script | A per-device script that prints the key | Cases where the configuration can't store a key |